Reading a polite "no" in the content of a Claude API response is not evidence that fallback malfunctioned. Fallback, which retries a request on another model, isn't triggered by an answer that declines in regular prose. That case is different from a safety classifier declining the request. The latter is a classifier refusal, and code identifies it by checking whether `stop_reason` equals `refusal`, not by inspecting the wording of the reply.